Getting an answer after a Claude model declines can mean paying for two attempts. The first charge is whatever the refusal cost, which may be nothing. The second comes from running the request on a different model, and that model's prices set the amount. On all platforms the total is the sum of the two, because a retry on a fallback model is billed separately from the refusal.